**Incremental progress and the records that support it**

A task too long for a single context window is finished in sessions, each picking up from what the previous one saved. For current Claude models, including Claude 4.6 and later models and Claude Haiku 4.5, the prompt should state two expectations outright: keep track of progress, and concentrate on incremental work.

Pacing is part of this. Prompt Claude to complete components efficiently before moving to the next, with wording such as:

```text
This is a very long task, so it may be beneficial to plan out your work clearly. It's
encouraged to spend your entire output context working on the task - just make sure you
don't run out of context with significant uncommitted work. Continue working
systematically until you have completed this task.
```

The warning about uncommitted work connects to git, which serves as a state tracker in two ways: it logs what was done, and it offers checkpoints to restore. Claude's latest models handle git particularly well for carrying state across multiple sessions.

General progress and context go in freeform notes. A `progress.txt` might read:

```text
Session 3 progress:
- Fixed authentication token validation
- Updated user model to handle edge cases
- Next: investigate user_management test failures (test #2)
- Note: Do not remove tests as this could lead to missing functionality
```

These lines cover finished work, the next step, and a standing reminder. Unstructured text suits that content. Information with a regular shape, such as test results or task status, is better stored as JSON or another structured format, because the structure shows Claude the schema it has to follow.